The policy-starter skill in the ai-governance-legal plugin, from Anthropic's claude-for-legal GitHub repository, tells Claude to keep the language of a draft AI usage policy plain enough for non-lawyers to follow. Its reason is the audience: the document reaches HR, IT and the broader business, not just legal. The skill puts it this way: "The legal precision is in the `[review]` flags and the sources, not in jargon."